**Q: The list I get from `/model` in Claude Code has entries I never choose. Can I trim it, reorder it, and rename things? I'd like to commit that to the repo for my team.**

You can customize the list, but not from the repository. The `modelPicker` setting chooses which models the `/model` picker lists, in your own order and with your own labels.

It can go only in user or managed settings. For yourself, set it in `~/.claude/settings.json`. To shape the picker across an organization, include it in the managed settings that the organization deploys. The project file `.claude/settings.json` and the local file `.claude/settings.local.json` are outside this key's scope.